**Question: If I submit a Claude message batch at 6 p.m., can I promise my team the results by 7?**

It is likely, but don't promise it. The Message Batches API processes Messages API requests asynchronously, and most batches complete within 1 hour. That figure describes most batches, not every batch. The maximum processing time is 24 hours, so for a 6 p.m. submission the outer bound is 6 p.m. the next day.

Plan hard deadlines around the 24-hour maximum, and treat one hour as the usual case. Any step that consumes the output should start when the batch's `processing_status` becomes `"ended"`, not at a fixed time on the clock.